A request can move to the SDK's standard Messages method once it relies on no beta feature, and upgrading from Claude Opus 4.5 or Claude Opus 4.1 to Claude Opus 5.6 removes the need for several beta headers. Both upgrade paths delete `interleaved-thinking-2025-05-14`. The Claude Opus 4.1 path additionally deletes `output-128k-2025-02-19` and `token-efficient-tools-2025-02-19`, while the Claude Opus 4.5 path additionally deletes `effort-2025-11-24`.